**When to schedule the rollout after a sales-assisted Claude upgrade**

To keep a migration from interrupting the workday, an organization going from Claude Team to Enterprise through the Anthropic sales team should schedule its internal rollout for the business morning after provisioning. The reason is that activation can take until late on the day of provisioning. Timing has to be settled early: the organization and its account executive agree on a go-live time before the contract is countersigned, and after countersigning the organization is provisioned on its contracted start date.